Every night a farm-equipment dealer's script sends service notes to Claude and asks, in the prompt, for "JSON only, with these keys." A cleanup function then trims stray sentences and renames keys before the record goes into the maintenance database, and that function keeps growing.

Structured outputs on Claude Platform take over this job. The developer describes the desired shape as a JSON schema, which is a formal description of the fields and their types, and sends it along with the request. Claude's response then follows that schema. In the Anthropic Python SDK the shape can be written as a Pydantic class:

```python
from pydantic import BaseModel

client = Anthropic()


class ServiceRecord(BaseModel):
    machine: str
    fault: str


response = client.messages.parse(
    model="claude-opus-5-6",
    max_tokens=1024,
    output_format=ServiceRecord,
    messages=[
        {
            "role": "user",
            "content": "Tractor T-14 came in with a leaking hydraulic hose.",
        }
    ],
)

print(response.parsed_output)
```

The feature is stable, and `claude-opus-5-6` is among the models that support it.